A video platform's agent starts slow transcoding jobs and tells Claude they are still in progress. After a 404 it resends the history, the next progress update fails the same way, and the developer concludes the chat is too big to keep server-side.

That conclusion may be wrong. The agent combines async tools with message threads, a Claude API beta (header `message-threads-2026-08-12`). A `tool_result` block with `status: "running"`, or a later block for that call, can make a continue request return `thread_not_found`. It can do so again directly after a replay, without meaning that the API failed to store the conversation.

Put those blocks into the replay itself: the full conversation with `system` and `tools` in a `"thread": {"type": "create"}` request. A create request takes every result that a request without `thread` takes.